**Q: I'm reading `output.json.id` from a `RemoteTrigger` result and TypeScript complains. Isn't `json` already an object?**

No, `json` is a string despite its name. The `RemoteTrigger` tool in the Claude TypeScript Agent SDK returns the API response status and body for the trigger operation in this form:

```typescript
type RemoteTriggerOutput = {
  status: number;
  json: string;
  summary?: string;
};
```

`status` holds the API response status as a number, and `json` holds the response body as a string, so you have to parse it before you can access properties. Both fields are always present. `summary` is an optional string, so check that it exists before showing it. Looking at `status` first tells you how the API responded before you work with the body.